**Bedrock computer use: 400 after a model swap**

*Changed only the model, from Opus 5.5 to Opus 5.6. Our browser-clicking QA bot on Amazon Bedrock now gets a 400. Why?*

The likely cause is the tool version. Claude Opus 5.5 accepts the `computer_20251124` computer use tool on Amazon Bedrock, but Claude Opus 5.6 returns a 400 error for it. Computer use with Claude Opus 5.6 on Bedrock requires the `computer_toolset_20260801` toolset.

Plan for more than replacing one identifier with another. The move also calls for updating your agent loop, the code that receives the model's tool calls and sends results back.